**Q: If I give a Claude API workspace its own input-tokens-per-minute limit, that replaces the organization's limit for that workspace, right?**

It does not. A Claude API workspace limit on input tokens applies alongside the organization's limit, not in place of it. This holds for both input-token rate limiter types: `input_tokens_per_minute`, which counts every input token including cache reads, and `input_tokens_per_minute_cache_aware`, which does not count cache reads.

With a workspace limit of either type set, both the workspace limit and the organization's limit are in effect. The two can also count differently, since on current models the organization's input-token limit usually has the type `input_tokens_per_minute_cache_aware`, while the workspace limit may be of either type.